**When Claude Code refuses to install another commit of a plugin**

Claude Code declines to install any commit of a plugin other than the one recorded for it when the catalog entry is pinned to a commit SHA. The catalog that does this pinning is the `claude-community` marketplace, which belongs to the community tier. Almost all of its entries have such a pin, though not every one, so the restriction holds wherever that catalog names a SHA for the plugin.